# How to review permissions after updating to Claude Code 2.1.246

These steps cover Bash allow rules, auto mode, directory changes and sandboxed network access in Claude Code, Anthropic's terminal coding tool.

**1. Read the startup warning about Bash rules.** An allow rule is a pattern for commands that Claude Code is permitted to run. Version 2.1.246 added a warning at startup for Bash allow rules whose wildcard comes before the subcommand, as in this rule:

```
Bash(git * main)
```

The reason for the warning is that a rule of this shape also matches options inserted before the subcommand. If the warning appears, check that you intend the rule to cover those commands too.

**2. Open `/permissions` and find the Auto mode tab.** The tab, also new in 2.1.246, is for viewing and editing the auto mode classifier rules.

**3. Expect new configuration as soon as you run `/cd`.** From 2.1.246, the destination directory's project settings, hooks, `.mcp.json` servers, skills and agents take effect right after the move. Before that release they took effect on `--resume`. The `.mcp.json` servers remain behind the usual approval prompt.

**4. Be ready to approve network hosts in the sandbox.** An earlier release, 2.1.243, stopped listing the allowed network hosts in the sandboxed Bash tool prompt. Claude therefore attempts a request instead of assuming that an unlisted host is blocked, and you can approve the new host.